**Q: An easier cancellation process should mean lost sales. Surely that's what happened when Fellow adopted Kodif's flow?**

Fellow found the opposite. When it implemented the AI-powered cancellation flow from Kodif, a support automation platform that uses Claude in Amazon Bedrock, revenue increased. Anthropic's case study explains the mechanism: customers who began a cancellation often realized they had forgotten to add items to their order. Because modifying the order was easy, they were encouraged to add more products instead of canceling, and overall order values rose. The case study gives no figure for the size of Fellow's increase.